How an output will be used decides its form in the Claude for Manufacturing plugin. Data that people will filter, pivot and check is delivered as an XLSX workbook, one tab per entity. Controlled documents keep the template that the plant already uses. Reports, dashboards and ranked analyses, which are read at a glance and referred back to, are the only kind built as HTML artifacts in the house look. This three-way split is set out in the plugin's artifact style guide, `shared/artifact-style.md`.